A CloudFront Response Headers Policy is how an AWS CloudFront distribution provides cross-origin isolation for a Zoom Meeting SDK Web app, which SharedArrayBuffer, the shared-memory web API, requires. The Zoom plugin in Anthropic's knowledge-work-plugins repository gives three steps:

1. Go to CloudFront > Policies > Response headers.
2. Create a custom policy with `Cross-Origin-Opener-Policy: same-origin` and `Cross-Origin-Embedder-Policy: require-corp`.
3. Attach the policy to the distribution.